**Choosing where a permission setting is saved in VSCode**

When answering a permission request in the Claude Code extension for VSCode, a user may want the setting kept for the session only, for this project, for all projects, or shared with the team. Claude Code 2.1.3 (January 9, 2026) made these four choices available through a clickable destination selector added to permission requests.